**Four mistaken beliefs about Sign in with Claude token signing**

Signing in with Claude is in beta. Anthropic signs the ID token that each sign-in produces, and the following misreadings of that signature lead to wasted debugging.

*"My app gets RS256 tokens, since that is what my library expects."* An app receives ES256-signed ID tokens from the start. It keeps receiving them until someone switches it to RS256 in the Claude Console. Anthropic uses no third algorithm for these tokens, so ES256 and RS256 are the only values to plan for.

*"If I configure my library for RS256, Anthropic will sign with RS256."* A setting in a library or identity service controls what that software accepts and nothing more. The signing side moves only when the app's **ID token signing algorithm** changes in the Claude Console. When a library expects RS256 but can verify ES256, the preferred repair is therefore to set the library to ES256 and leave the app as it is.

*"Changing to RS256 will revoke refresh tokens or give users new identifiers."* The switch covers both sign-ins and refreshes, but it does not revoke refresh tokens and it does not alter the token's `sub` value. It is also reversible: choosing **ES256** again in the same Console setting undoes it.

*"Once the signature verifies, the token can be trusted completely."* A good signature shows that the token is real and that Anthropic issued it. The app still has a second job after that, which is checking the ID token's claims.